A `ver` claim of `1.0` in a decoded Microsoft Entra token tells you that your Azure workload is receiving v1.0 tokens for the Claude API audience. This happens when Workload Identity Federation is set up on a reused app registration where no access token version was ever set. Entra issues v2.0 tokens when the audience app registration asks for version 2. The property behind this is `requestedAccessTokenVersion`, written as `api.requestedAccessTokenVersion: 2` in the v2.0 configuration.